A data engineer needs a coding agent to run tests against a staging database and pull packages from a company registry. Both are reachable only from inside the office network, and she would rather not open them to the outside world.

Claude Code self-hosted environments address this through network access. In a self-hosted environment, Claude Code sessions run on the organization's own infrastructure, inside its network. Because the session is already inside, it can reach internal services, databases and registries without those systems being exposed to the public internet. Her staging database and package registry can stay internal while a session works with them. Anthropic named network access as one of the key reasons organizations in its preview program adopted self-hosted environments, which were in public beta as of Anthropic's August 6, 2026 announcement.